The communications lead at a regional theater has a list of questions before the new season: which search terms people use, what rival venues are doing, which sites link to the theater, and whether the website has problems. She would also like to bring in the Google reports the theater already uses.

OpenSEO, a search engine optimization plugin for Claude listed in the Claude marketplace, covers each item. According to its listing, users can do keyword research, competitor research, backlinks (links from other sites) and site audits, "and much more." It also connects with popular integrations such as Google Search Console and Google Analytics.

Her four questions map onto those four named tasks, and the two Google services are the integrations the OpenSEO listing mentions by name.